**A custom ssh script is ignored on Windows**

Hana wrote a small `ssh.cmd` file that adds her usual options before it calls the real client. Her terminal still uses it, but remote coding sessions started from Claude Desktop on Windows behave as if the script weren't there.

That follows from a change to SSH in Code. Claude Desktop v2.37337.1 (2026-10-13) changed SSH on Windows to use only an `ssh.exe` found on `PATH`, the list of folders that Windows searches for programs. A `.bat`, `.cmd` or `.ps1` wrapper named `ssh` was no longer run.

Hana should confirm that a real `ssh.exe` sits in a folder on `PATH`. She should also expect that options added only by the wrapper don't reach her Code sessions, since Claude Desktop doesn't run that file.